Letting a reader jump from a call to its code depends on a location at the end of each row. When html-plan's pack step locates the file, via `--root <repo>` or `ref="<sha>"`, it embeds ±6 lines around that spot. A file not yet created has nothing to open. For a function being added to an existing file, the html-plan skill says to cite the line it follows. In both cases the important call should have a sketch in a level-3 claim, the "Where?" level of the plan, which a tap also opens. This is how `doc-calls` rows behave in this plugin from Anthropic's claude-plugins-community repository.

```
node runtime/pack.mjs plan.html --root <repo>
```